# Code review: a Managed Agents cloud environment with packages

The change under review uses the Python SDK to define an environment, the sandbox configuration for Claude Managed Agents (beta). The agent also has to call `api.example.com`.

```python
environment = client.beta.environments.create(
    name="data-analysis",
    config={
        "type": "cloud",
        "packages": {"pip": ["sqlalchemy"], "gem": ["rails"]},
        "networking": {"type": "limited"},
    },
)
```

**Blocking: the API will answer 400.** `packages` alongside `limited` networking needs `allow_package_managers` set to `true`.

**Blocking: the API host is unreachable.** A bare `{"type": "limited"}` allows no hosts. Session attachments (files, memory stores, GitHub repositories) would still work, but a sandbox call on port 80 or 443 to `api.example.com` would receive a 403 naming that host. List it in `allowed_hosts`. An explicit allowlist holding only what the agent requires, audited regularly, is the recommended practice.

**Suggestion: pin versions.** Syntax varies by manager: pip uses `"sqlalchemy==2.0.30"`, gem uses `"rails:7.1.0"`, and cargo (Rust) and npm (Node.js) use `"hyperfine@1.18.0"` and `"express@4.18.0"`. The remaining two managers are `go`, for modules such as `"golang.org/x/tools/cmd/goimports@latest"`, and `apt`, for system packages such as `"graphviz"` installed by apt-get.

**Note: key order is not install order.** Packages are in place before the agent uses the sandbox, and managers execute alphabetically (apt, cargo, gem, go, npm, pip), so gem precedes pip here.

Revised version:

```python
environment = client.beta.environments.create(
    name="data-analysis",
    config={
        "type": "cloud",
        "packages": {"pip": ["sqlalchemy==2.0.30"], "gem": ["rails:7.1.0"]},
        "networking": {
            "type": "limited",
            "allowed_hosts": ["api.example.com"],
            "allow_package_managers": True,
        },
    },
)
```